After several rounds of feedback, a landscape designer has a planting proposal from Claude that reads well. He is tempted to send it to his client as is, though he knows things about the site that never entered the chat, such as the corner that floods each spring.

In the AI Fluency Framework taught on Claude Academy, the Description-Discernment loop has a fourth step after Describe, Discern and Refine, called Integrate. Here the person adds their own perspective, creativity or domain knowledge. The person also makes the final decisions about what to keep, modify or discard, and takes responsibility for the final output. The designer therefore swaps the plants in the wet corner, cuts a section his client won't want, keeps the rest, and sends the proposal as work he is responsible for.